A switch of `egress.mode` to or from `closed` or `gateway` breaks the sandboxes that already exist in self-hosted Claude Managed Agents on Kubernetes. They stop working, and replacing them deletes their `/workspace` files. Settle this `cma-values.yaml` value, which controls what sandboxes can reach, ahead of real sessions. To use `gateway` from the first install of the sandboxes, follow the steps for setting up the egress gateway and change `upgrade` to `install` in their last `helm` command.